**`shared.reflect_prompt`**

`shared.reflect_prompt` stores the open-ended or reflective prompt that the social studies reference of Anthropic's `k12-lesson-differentiation` skill requires at the end of each student worksheet. The prompt is present on all three tiers (Below, At and Above) and is not optional for any of them. One example is "Whose perspective is missing from these sources?" It must also be named in each tier's **Worksheet tasks** line in the teacher plan, since a printed task the plan never mentions is a failure.